**Glossary: identifiers met while using Claude API tool search**

Tool search lets Claude look through a catalog of deferred tools (those loaded only on discovery) and bring in the ones it needs.

**`srvtoolu_...`** is the ID form of Claude's call to the built-in search tool, which runs on Anthropic's servers. A request that supplies a `tool_result` for this ID is rejected. Your user message answers only the discovered tool that Claude went on to call.

**`tool_search_tool_result`** is the block in which the built-in search reports back. It is a server-side format. A custom client-side search never produces it, and always returns a standard `tool_result` containing `tool_reference` blocks.

**`tool_reference`** points to a tool by name. Any tool referenced this way must be defined in the top-level `tools` parameter, normally with `defer_loading: true`.

**`tool_references`** is the array of matches inside a `tool_search_tool_search_result`. An empty array means the search ran and nothing matched, which is not an error.

**`invalid_tool_input`** is the `error_code` for bad search input, such as a malformed regular expression or a regex pattern over 200 characters.

**`too_many_requests`** is the `error_code` for exceeding the rate limit on tool search operations.

**`mcp_toolset`** is the entry that configures tools arriving from an MCP server through the MCP connector. Deferral for those tools is set here and not on individual tool definitions.

**`default_config`** and **`configs`** belong to an `mcp_toolset` entry. Setting `defer_loading` in `default_config` covers the entire server, while setting it in `configs` works tool by tool.